**I assumed Proxy Mail QA was only for login and password emails. Can it test promotional ones too?**

It can. Alongside its account-email skills, the Proxy Mail QA plugin in the Claude marketplace includes `marketing-email-testing`, a skill that tests an app's marketing and offer emails. Its checks include welcome coupons and checkout, whether an offer is limited to one per person, whether unsubscribing sticks, consent rules by country, and the timing of a welcome series.